**Does a session budget cap my whole workspace's spend?**

*I set a budget on our Claude Managed Agents sessions, so I figured I could drop our workspace limit. The budget keeps daily costs under control now, doesn't it?*

Keep the workspace limit. A session budget, available under the `managed-agents-2026-04-01` beta header, is a per-session control. It caps the list cost of one run and pauses that session with the stop reason `budget_reached` when the total reaches the cap. It doesn't bound an organization, a workspace, or a day of traffic.

If you start fifty sessions in a day, each budget applies only to its own session, and none of them limits the combined total. A session budget composes with the spend limits you already set at those broader levels rather than replacing them, so use both.